**Q: Zoom Video SDK for Web: how do I subscribe to an event, and how do I unsubscribe?**

Both operations are methods on the client object. You call `client.on` with the event name and a callback to register a listener, and the callback receives the event's payload. You call `client.off` with the event name and the handler function to remove that listener. The event-handling guide in the Zoom plugin for Claude, a partner-built plugin in Anthropic's knowledge-work-plugins repository, gives the pattern this way:

```javascript
// Register event listener
client.on('event-name', (payload) => {
  // Handle event
});

// Remove event listener
client.off('event-name', handlerFunction);
```

Here `'event-name'` stands in for a real event such as `'connection-change'` or `'user-added'`.